# The six groups of the hiring-screener onboarding checklist

Anthropic's Small Business plugin, kept in the anthropics/knowledge-work-plugins repository on GitHub, includes a skill called hiring-screener. Its onboarding reference covers the period from a candidate's acceptance to the end of their first 30 days. When the business owner picks someone, the reference tells Claude to generate a checklist in six groups, with owners and dates on every line.

**Paperwork** holds the offer letter, employment agreement, direct deposit, emergency contact, any policy acknowledgments, and the country's right-to-work and tax-withholding forms. In the US these forms are the I-9 with supporting documents and the W-4 with its state equivalent. For other countries the skill substitutes local equivalents, following `Country` in the `## Business context` block. Role-specific items belong here too, such as a driving record consent for a driving role or certification copies where the work requires them.

**Payroll and benefits** lists the employee record, pay rate, pay schedule, classification, tax withholding, benefits enrollment and its deadline, and the start of paid time off (PTO) accrual.

**Access and accounts** lists email, phone, needed software, building or shop keys, alarm code, vehicle assignment and fuel card.

**Equipment** means tools, a laptop or tablet, uniforms, personal protective equipment (PPE) and a vehicle, ordered early enough that day one is not spent waiting.

**People and schedule** records who the hire reports to, who they shadow in week one, the day-one schedule hour by hour, and introductions to everyone they will work with.

**Learning** gathers the standard operating procedures (SOPs) relevant to the role, in reading order, from whatever the business already has written down. It also carries safety and compliance training with its deadline and a first-week goal stated concretely.